**Recipe: memory stores with an `ant` CLI worker launched from Python**

*Goal.* Use memory stores in Claude Managed Agents (beta) sessions that each run in a self-hosted Docker container, where Python SDK poller code on the host claims work and `ant beta:worker run` is the container's entrypoint.

*Ingredient 1: a recent CLI.* Put `ant` 1.33.0 or later in the image. Version 1.32.0 is the first that runs on the work item's secret alone, without the environment key, but memory stores need 1.33.0.

*Ingredient 2: the secret.* Anthropic issues it for one session, and it arrives on the claimed work item. The worker uses it to authenticate and also needs it to mount memory stores. It reaches the worker through `ANTHROPIC_WORK_SECRET`, the same variable used when `ant beta:worker poll --on-work` claims the work.

*Method.* Call this function for each work item that the poller gives you:

```python
import asyncio
import os
from anthropic.types.beta.environments import BetaSelfHostedWork

async def launch_container(work: BetaSelfHostedWork) -> None:
    env = os.environ | {
        "ANTHROPIC_WORK_ID": work.id,
        "ANTHROPIC_SESSION_ID": work.data.id,
        "ANTHROPIC_WORK_SECRET": work.secret or "",
    }
    launcher = await asyncio.create_subprocess_exec(
        "docker", "run", "--rm", "--detach",
        "-e", "ANTHROPIC_ENVIRONMENT_ID",
        "-e", "ANTHROPIC_WORK_ID",
        "-e", "ANTHROPIC_SESSION_ID",
        "-e", "ANTHROPIC_WORK_SECRET",
        "-e", "ANTHROPIC_BASE_URL",
        "your-image", env=env,
    )
    await launcher.wait()
```

`ANTHROPIC_ENVIRONMENT_ID` comes from the host's environment, and `ANTHROPIC_BASE_URL` is forwarded only when the host has it set.

*Cautions.* You can swap `docker run` for another sandbox launcher, but never forward the environment key or your API key. Because the agent's commands can read `ANTHROPIC_WORK_SECRET`, set it only in the container for that session and keep it out of logs.

*Variation.* Non-default memory sync settings require an SDK entrypoint built on `EnvironmentWorker` in place of `ant beta:worker run`.